`inferenceGatewayAutoModeServerChecks` set to `false` kept Auto mode's built-in safety check in Claude Desktop from v6.28899.2 (2026-11-19), the release in which the key became on when unset and the gateway's provider began running the check on Gateway connections. The `false` value takes effect after users relaunch, and it lasts only until Claude Code drops the built-in check. The key must not be added to `gateway.yaml`, because a Claude apps gateway won't start with it there.